**Q: I'm new to the Zoom API and just want to make one meeting from the command line. What does the request look like?**

A: Send a `POST` to `https://api.zoom.us/v2/users/me/meetings` with two headers, `Authorization: Bearer {accessToken}` and `Content-Type: application/json`. This is the quick start from the Meeting Automation guide in the Zoom plugin, a partner-built Claude plugin in Anthropic's knowledge-work-plugins repository:

```bash
curl -X POST "https://api.zoom.us/v2/users/me/meetings" \
  -H "Authorization: Bearer {accessToken}" \
  -H "Content-Type: application/json" \
  -d '{
    "topic": "Automated Meeting",
    "type": 2,
    "start_time": "2024-01-15T10:00:00Z",
    "duration": 60
  }'
```

The JSON body has four fields: `topic`, `type` set to 2, `start_time` written as a UTC timestamp, and `duration`. Replace `{accessToken}` with your own token. The guide lists a Server-to-Server OAuth or OAuth app and the `meeting:write` scope as prerequisites.